**Questions and answers: what "Claude in Microsoft Foundry: Tool Integrations in Practice" covers**

*What problem does the webinar address?*
It addresses the limit of prompting alone. A single well-crafted prompt takes an agent only so far, and this on-demand session shows how tool integrations available for Claude in Microsoft Foundry hosted on Azure carry an agent further.

*Does it start from a finished project?*
No. The workflows are built from scratch, and the session covers the setup choices that matter most, along with how to get them right from the start.

*What agent gets built?*
The demonstration agent picks the right tool with tool search, runs a search of the web, and pulls in a document. It also calls an external tool by way of the MCP connector, and structured outputs give its final result its shape.

*What governs the data that leaves Azure?*
With Claude in Microsoft Foundry hosted on Azure, the scoping of the MCP connector, the integration the agent uses to call an external tool, controls what data leaves a customer's Azure environment. The webinar lists this among the things viewers will learn.

*Was the rebroadcast a live presentation?*
The presentation was pre-recorded, replaying a session from 3 September. The live element was the chat, where members of the Anthropic team answered questions.